Re-declaring system instructions and tool changes after Claude API on-demand compaction (beta `compact-2026-09-04`) restores settings that lapsed because they sat inside the summarized messages. The re-declaration is a `role: "system"` message on the first request that adopts the `compaction` summary block. Its position is directly after that request's new `user` turn, and it remains there on later requests. The resulting order is the block, the kept turns, the new `user` turn, then the system message. Placing it between the block and the kept turns breaks the thinking in those turns.